**Why a conversation with code or files may not be shareable**

A member of a Claude Enterprise organization may be unable to share a conversation after Claude has run code or created a file in it. In the unified Claude experience (Chat and Cowork unified), conversations containing that kind of agentic work have a double requirement for sharing. The organization needs Share cloud sessions turned on as well as Share chats.